A consultancy advises both law firms and drug developers, and its technical lead has been pasting long background material for both fields into one assistant's context. The assistant now carries far more than any one request needs. Anthropic's article "Building multi-agent systems: When and how to use them" (January 23, 2026) calls the alternative domain expertise specialization.

Some tasks benefit from deep domain context that would overwhelm a generalist agent. Anthropic's examples are a legal analysis agent that might need extensive context about case law and regulatory frameworks, and a medical research agent that might need specialized knowledge of clinical trial methodology. Instead of loading all of that into one agent, each specialized agent carries the focused expertise relevant to its own responsibilities. The lead could build a legal agent and a medical research agent, each holding only its field's material.